A tabletop-style text adventure keeps every move of a campaign in one conversation with Claude. The developer's plan was to let the story grow until it no longer fit, and only then ask for a recap to shrink it.

That ordering doesn't work with on-demand compaction, the Claude API beta (header `compact-2026-09-04`) that returns a summary when a request includes `"compaction": {"type": "summarize"}`. The compaction request carries the conversation itself, and those messages must still fit inside the model's context window. A history that has already outgrown the window is too late to summarize this way.

The game should act earlier. After each turn it can add `input_tokens` and `output_tokens` from the last response's `usage`; with prompt caching, it also adds `cache_read_input_tokens` and `cache_creation_input_tokens`. Once that estimate passes a chosen limit below the context window, the game sends the compaction request.